To confirm that each agent in a Claude team actually saw the elapsed time, you can read the run's own log. The Python agent loop in the Claude Cookbook's multi-agent latency notebook records three tagged kinds of entry: `[task]`, `[clock]` and `[report]`. A `[clock]` entry holds the exact line added to the agent's latest user message just ahead of a Messages API call, and it appears only in runs where `show_clock` is true. The function producing those lines, called by `run_agent` on every turn, is `stamp_elapsed(messages, clock)`.